# Review comments: a nightly sync job for Claude Enterprise projects

The job under review copies project and session records from the Compliance API and adds usage figures from the Claude Enterprise Analytics API.

**Comment 1: the job rereads every session.** On December 3, 2026, the Compliance API's remote session list gained a way to return only sessions with activity since a given time. Pair the ordering parameter with a lower bound:

```
order_by=updated_at&updated_at.gte=<time of last run>
```

`updated_at.gt` is the other accepted bound.

**Comment 2: the job assumes one kind of project.** The Compliance API started covering the new projects experience on November 30, 2026, in beta for Claude Enterprise organizations. Project endpoints mark these projects with `is_coordinated` set to `true`, and their IDs begin with `chan_`. Store the flag so reports can separate them from classic projects. Their sessions come back from the remote session endpoints.

**Comment 3: classic IDs reach the project filter.** The author passes every known project ID to this filter on the remote session list:

```
project_ids[]=<project ID>
```

The filter returns the sessions of the named projects, but it takes only IDs from the new projects experience. Pass `chan_` IDs only.

**Comment 4: usage for new projects is missing.** The job calls the classic project usage endpoint, which reports classic projects and nothing else. Daily usage of the new projects experience arrived on November 30, 2026, also in beta for Claude Enterprise organizations, at a separate path:

```
GET /v1/organizations/analytics/projects
```

Call both endpoints if the report should cover both kinds.